A maintenance planner asks Claude for Manufacturing two things in one morning. First she wants a single count of open jobs. Later she wants a ranked diagnosis to take into a meeting. Should both come back as formatted pages?

Only the second should. The plugin's artifact style guide tells its skills to build an artifact, meaning an HTML page, when the user will refer back to the output, print it, take it into a meeting, or hand it to someone else. Its examples are a data quality report, a morning production report, a ranked diagnosis and a scored comparison. For a single number or a one-line answer, the guide says to skip the page: the chat reply is the deliverable, and a page wrapped around one sentence is noise.